A recipe app extracts ingredient lists by requiring Claude to call one function on every request. It ran on Claude Opus 5. After the developer switched the model to `claude-opus-5-6`, each request failed with a 400 error, and changing the thinking settings made no difference.

The cause is forced tool use, meaning a `tool_choice` type of `tool` or `any` in the Claude API. These models reject both types with a 400 error whatever the thinking settings:

- Claude Fable 5.2 and Claude Fable 5.1
- Claude Mythos 5.2 and Claude Mythos 5.1
- Claude Opus 5.6 and Claude Opus 5.5
- Claude Sonnet 5.6 and Claude Sonnet 5.5

Other models, Claude Opus 5 among them, accept forcing. To stay on Claude Opus 5.6, she sets `tool_choice` to `auto`, asks for the tool by name in the `user` message, and checks the response for a `tool_use` block, since Claude might answer without calling it.